**`client.beta().user_profiles()` in the Anthropic Rust SDK**

`client.beta().user_profiles()` is the beta client for user profiles in the Anthropic Rust SDK. Three of its methods return `BetaUserProfile` when awaited: `create(UserProfileCreateParams)` sends `POST /v1/user_profiles`, `retrieve(UserProfileRetrieveParams)` sends `GET /v1/user_profiles/{user_profile_id}`, and `update(UserProfileUpdateParams)` sends `POST /v1/user_profiles/{user_profile_id}`. `list(UserProfileListParams)` sends `GET /v1/user_profiles` and returns `Page<BetaUserProfile>`. `delete(UserProfileDeleteParams)` sends `DELETE /v1/user_profiles/{user_profile_id}` and returns `BetaDeletedUserProfile`.

```rust
// params: UserProfileCreateParams
client.beta().user_profiles().create(params).await
// returns BetaUserProfile
```